**Serving an MCP server on a path other than `/mcp`**

Deploying at a URL whose path isn't `/mcp` means the server's route has to change along with the URL. Where that happens depends on the language in the Model Context Protocol (MCP) authorization tutorial's examples (protocol revision 2026-07-28). In C#, the example reads the path out of the server URL and passes it on:

```csharp
app.MapMcp(mcpPath).RequireAuthorization("mcp:tools");
```

Python takes the route as an argument of `mcp.run` named `streamable_http_path`, and in TypeScript it is the path of the `app.all` call.